**Code review: a `spawn-runner` hook that branches on the spawn reason**

This hook belongs to a Claude Code self-hosted environment (public beta, Team and Enterprise plans). The orchestrator runs it whenever Anthropic requests an on-demand runner. `first-time-setup` and `submit-runner` stand in for the team's own commands.

```bash
case "$CLAUDE_RUNNER_SPAWN_REASON" in
  session_created) first-time-setup; submit-runner ;;
  resumed|requeued) submit-runner ;;
esac
```

**The variable can be unset.** `CLAUDE_RUNNER_SPAWN_REASON` carries the reason for each spawn request and needs Claude Code v2.1.318 or later on the orchestrator. Read it as `"${CLAUDE_RUNNER_SPAWN_REASON:-}"`.

**Some requests never start a runner.** A request with `runner_lost` or `hook_failed` matches no branch, so nothing is submitted. The hook must start the runner whatever the value is.

**The `case` has no default.** Anthropic can add values, so a hook that branches on the reason keeps a `*)` branch.

**`session_created` is not a dependable first-request signal.** It does mark the first spawn request for a new session. However, if a fixed-fleet or standby runner held the session earlier, the first request that reaches this hook can carry `runner_lost`, and `first-time-setup` would be skipped. Remove that dependency from the hook.

The revision uses the reason for logging, paired with `CLAUDE_RUNNER_SESSION_UUID`, and submits on every path:

```bash
reason="${CLAUDE_RUNNER_SPAWN_REASON:-}"
echo "spawn reason=$reason session=${CLAUDE_RUNNER_SESSION_UUID:-}"
case "$reason" in
  hook_failed) echo "previous request was reported as failed" ;;
  *) ;;
esac
submit-runner
```